**Is there a library for a Zoom RTMS server, and which one should I pick?**

The Zoom plugin for Claude offers two routes in its quickstart for Realtime Media Streams (RTMS). The recommended one is RTMSManager, which ships in Zoom's official samples repository. You clone the samples, move into the JavaScript boilerplate and install its dependencies:

```bash
git clone https://github.com/zoom/rtms-samples.git
cd rtms-samples/boilerplate/working_js
npm install
```

The second route is the `@zoom/rtms` SDK, which you install from npm together with Express:

```bash
npm install @zoom/rtms express
```